**`error.details.error_code` on a failed continue request**

`thread_not_found` is the value of `error.details.error_code` when the Claude Messages API cannot continue a message thread (beta), a conversation kept briefly on the server. The continue request returns HTTP 404 and gives no reason for the failure.

```
error.details.error_code: "thread_not_found"
```

Read this field before replaying, meaning before resending the full conversation in a new create request. A 404 caused by an unknown model is not a thread error.